After switching his TypeScript agent from Claude Sonnet 4.6 to a newer model, Mateo finds that the checklist panel in his app stays empty, even though the work still gets done.

The cause is model availability of the task-tracking tools in the Claude Agent SDK, the tools through which Claude keeps a written todo list. `TodoWrite`, `TaskCreate`, `TaskGet`, `TaskUpdate` and `TaskList` are available by default only on Claude Opus 4.7, Claude Sonnet 4.6, Claude Haiku 4.5 and earlier models. Every other model, including any model ID that Claude Code doesn't recognize, needs an opt-in. This default set applies in Claude Code v2.1.268 and later, which the TypeScript Agent SDK bundles from v0.3.268.

Mateo restores his panel by opting the session in through the `query()` options:

```typescript
options: { env: { ...process.env, CLAUDE_CODE_ENABLE_TODO_TOOLS: "1" } }
```